**Before and after: a per-product tally of remote sessions in Python**

A script for a Claude Enterprise organization counts sessions by product, using the `data` array from the Compliance API call `GET /v1/compliance/apps/sessions/remote`.

Before:

```python
LABELS = {"cowork_remote": "Cowork", "claude_tag": "Claude Tag"}

def label(session):
    return LABELS[session["product_surface"]]
```

The lookup raises `KeyError` on `claude_projects`, the value for sessions in the new projects experience. It fails the same way on `None`, because `product_surface` is a string or `null`.

After:

```python
LABELS = {
    "cowork_remote": "Cowork in the cloud",
    "claude_tag": "Claude Tag (Slack)",
    "claude_projects": "New projects experience",
}

def label(session):
    surface = session["product_surface"]
    return LABELS.get(surface, surface)
```

The revision passes an unknown value through unchanged. The same treatment suits `status`, and fields that the script does not expect should be ignored. Handled this way, the integration keeps working when new statuses and product surfaces ship.

The `cowork_remote` total mixes several kinds of work. It includes Cowork sessions started on claude.ai web or mobile, cloud runs of Cowork scheduled tasks, and the sessions in which a chat from the unified Claude experience continues. That last group overlaps with the chat endpoints, which are the way to retrieve such a chat together with the part that ran in the cloud. An export that takes both chats and remote sessions holds most of that work twice.

Removing one copy loses content, because each record can hold material that the other does not. Attached files and long pasted text, for example, are absent from the remote session's user messages, which usually give no hint that they exist. The chat lists them in `files`, so both records should be kept.